A dance school's developer has drafted 6,000 characters explaining to the timetabling agent where its saved studio notes are, what they contain, and how to treat them during recital week.

Much of that draft is unnecessary with Claude Managed Agents memory stores (beta), which hold text documents across sessions. For each attached store, the platform automatically adds a short note to the system prompt with the display name, mount path, access mode, the store's `description`, and any `instructions`. Location and contents are covered by that note.

The recital-week advice belongs in `instructions`, an optional field for session-specific guidance. Its cap is 4,096 characters, so the draft must shrink. The entry in the session's `resources` array, in Python:

```python
{
    "type": "memory_store",
    "memory_store_id": store.id,
    "instructions": "Recital week: check studio conflicts before proposing any slot.",
}
```

On Amazon Bedrock, service-run memory tools replace the mounted directory.